`auth.issuers`, the sign-in issuers setting of self-hosted Claude Managed Agents, must be replaced with its current value in the old configuration files during a rollback. Otherwise, one person might be able to pass as another. In those files, also remove access that the new files don't allow, such as a group's role or an allowed host, and update each credential replaced during or after the upgrade. If you turned on the egress gateway after the upgrade, turn it on there too, or sandboxes regain their earlier network access.